Seeing only twenty records come back from `GET /v1/organizations/users` or `GET /v1/organizations/invites` does not mean a Claude Enterprise organization has only twenty. Twenty is the default page size, set by the Admin API's `limit` parameter, which can be raised as far as 1,000. The records sit in `data`, while `first_id` and `last_id` are the IDs used to page onward. A follow-up request may include `before_id` or `after_id`, never both together. Keep requesting pages until a response shows `has_more` as `false`.